**Q: I'm new to the riv2025-long-horizon-coding-agent-demo repo and want to be sure I have the vocabulary right. The "harness" is the repo's own code, and Canopy is something separate that the agent produces?**

That's correct. ONBOARDING.md in Anthropic's archived repository anthropics/riv2025-long-horizon-coding-agent-demo uses "harness" for the repository's own codebase, the system that runs the agent, and says explicitly that it is not the app being built. The "generated app" is the code that the agent writes, which in this demo is Canopy. The generated app lives on the `agent-runtime` Git branch, where the agent commits its work.